**Q: I have code execution turned on, yet Claude hit a context limit right after I pasted a huge block of text as my opening message. Wasn't automatic summarization supposed to prevent that?**

It reduces interruptions but doesn't cover every case. Automatic context management, which requires code execution, has Claude summarize earlier messages when a conversation approaches the limit of the context window, the amount of information Claude can handle in one chat. Rare edge cases can still reach context limits, and a very large first message is one of them.

For large amounts of material, consider a Claude project. Projects use retrieval-augmented generation (RAG), which loads only the relevant content into the context window.